Several Claude for Intune users in different subsidiaries tell a help desk lead, on the same morning, that signing in looks different. He suspects that someone flipped a switch that covers every organization at once.

He can check in the Compliance API. `GET /v1/compliance/activities` returns `parent_organization_settings_updated` activities, each with an `updates` array of setting changes. An update of type `claude_for_intune_browser_sso_enabled` records a change to the parent organization setting that turns on browser single sign-on for Claude for Intune for all of its organizations.

```json
{
  "type": "claude_for_intune_browser_sso_enabled",
  "previous_value": false,
  "current_value": true
}
```

`previous_value` says whether the setting was on immediately before the change, and `current_value` says whether it was on immediately after. Both are optional booleans that can be null, so a script must handle missing and null values as well as `true` and `false`.